**Debugging a web page without leaving the browser**

A developer whose page misbehaves usually needs three kinds of evidence: the errors that were thrown, the network requests that were made, and the current DOM state. Claude can read all three directly from the browser's console output and help track down the cause, so the debugging stays inside the browser. The feature that provides this is console log reading in Claude in Chrome, the extension for Google Chrome offered on paid Claude plans.